**Tool approvals and call timeouts for MCP in Claude Desktop on 3P**

How long a Model Context Protocol (MCP) tool call may run in Claude Desktop on 3P (third-party deployments) is set by the timeout key `mcpToolTimeoutSec`. The lifetime of tool approvals for scheduled tasks comes from `mcpScheduledTaskApprovalLifetimeDays`. Persistent approvals have two keys: `mcpPersistentAlwaysAllowEnabled` allows persistent tool approvals, and `mcpWriteToolsAlwaysAllowEnabled` allows persistent approvals for write tools. Administrators find all four under Connectors, each marked with the Admin Console badge for that additional deployment type.